"I spend my day on emails, slide decks and summaries for the partners. Do I need to learn programming first?" asks an executive assistant at an accounting firm. According to Austin Lau, growth marketing lead at Anthropic, she does not. In his June 3, 2026 article he says Claude Cowork is for people whose job is non-technical knowledge work: emails, decks, spreadsheets, docs, meetings, and requests like "can you pull together a summary of this". He states that users don't need to know how to code, and don't need to know what an "agent" is or how to build one. Anyone who has spent time copy-pasting questions into an AI chat tab and copy-pasting the answers back out, he argues, already knows how to use Claude Cowork: "It's that, minus the copy-pasting."